An operations assistant at an events company is asked by a developer, "Which meeting should the embedded player open?" She needs to know what value to hand over and where to look it up. The value is `ZOOM_MEETING_NUMBER`, as described in the Meeting SDK reference of the Zoom plugin in Anthropic's knowledge-work-plugins repository. It identifies the meeting to join or start.

The reference marks it as required "Per flow", which sets it apart from the SDK key and secret that are always required. It lists three places to get the number: the Zoom meeting invite, the Zoom web portal, or the Meetings API. The assistant can read it from the invite or the portal, while the developer could fetch it through the API.